Can a Claude Managed Agents application drop its own event loop once the TypeScript SDK executes custom tools? It cannot. The helper that runs allowed calls, returns their results and reconnects never sends a `user.tool_confirmation`, and it does not display what the agent says. The developer's loop keeps handling approvals and `agent.message` events alongside it. The helper in question is the session tool runner, obtained from `client.beta.sessions.events.toolRunner`.